**Decision guide: does an MCP schema need a `$schema` field?**

Schemas embedded in Model Context Protocol (MCP) messages, such as a tool's `inputSchema`, can name their JSON Schema version (their dialect) in a `$schema` field. The cases below follow SEP-1613 (created 2025-10-06). That proposal is a historical record, and the current MCP specification and its changelog set today's requirements.

**The schema is written for 2020-12.** The field can be left out, because servers MUST generate 2020-12 schemas by default. Stating the dialect anyway is valid, as in the proposal's example:

```json
{
  "$schema": "https://json-schema.org/draft/2020-12/schema",
  "type": "object",
  "properties": {
    "name": { "type": "string" }
  }
}
```

**The schema uses another dialect.** Schemas MAY declare a different dialect through `$schema`, and a server that uses a non-default dialect MUST include the field.

**The schema is an existing, basic one with no `$schema`.** It defaults to 2020-12. Schemas limited to `type`, `properties` and `required` work across versions, and SEP-1613 describes the default as technically a clarification rather than a breaking change. A schema that assumed draft-07 may still need migration.

**Why the field is optional and not banned or always required.** A design with no default dialect was rejected as verbose boilerplate. Giving several versions equal standing was rejected because it brings unpredictability and fragmentation, and draft-07 was passed over as the default for being older and less capable. Explicit declarations were allowed because they give existing schemas a migration path, add flexibility without changing the protocol, and match JSON Schema best practices.